A good PR description, as defined by the `CLAUDE.md` guide of `anthropic-sdk-csharp` (Anthropic's official C# SDK), answers three questions. It says what was wrong, where a short before/after helps. It says what changed. It says what gives confidence, which means the failing-then-passing test plus any manual verification. The description also calls out behaviour changes and anything that was left unverified.